Two thresholds, 1% and 10%, decide how a difference between a TRES Finance balance and a DeBank balance is labelled. A gap of more than 10% earns the red Major badge (`#ef4444`), a gap of 1–10% earns the orange Minor badge (`#f59e0b`), and anything under 1% counts as a green Match (`#22c55e`). These grades appear in the discrepancy report of the `tres-asset-balance-validation` skill from the TRES Finance plugin for Claude Code.